**Design note: inputs and outputs of the Claude Cowork outside counsel review**

**Goal.** Outside counsel management, a 10-minute legal use case for Claude Cowork on Claude Academy, is built around one meeting: the call with a law firm's relationship partner. Off-pattern billing entries and budget drift should be known before that call starts.

**Inputs.** Data comes through connectors to the matter system. The iManage connector brings invoice history, budgets and matter files, which puts the variance check on the system of record. The NetDocuments connector brings billing detail and matter workspaces, so that entries are checked against the company's guidelines and the check does not rest on a sample.

**Analysis.** The prompt asks Claude to list each drifting matter "with the variance and driver". An over-budget matter is a number, while the reason it is over is what the two sides discuss. Each row therefore names the activity that pushed the matter past its budget.

**Outputs.** The prompt closes by telling Claude to "draft the talking points", so the analysis becomes the meeting prep. The Microsoft 365 connector delivers the variance table as Excel and the talking points as Word.

**Consistency.** A team can turn the finished review into a custom skill named `/counsel-spend-review`. The skill holds the billing guidelines, the variance thresholds and the talking-point format. Once it is shared, legal ops and in-house owners run every firm the same way, and each partner conversation begins from the same prep.